Friday's deploy for a library's reading-companion app trims the tool list and moves genre notes out of the system prompt. Many readers are midway through a novel with a Claude API conversation still open. For those in-flight conversations the deploy is an edit, even where content was only moved out of `system` or `tools`.

The safe rollout keeps two versions. Conversations already underway continue to receive their stored `system` and `tools` bytes, and only new conversations get the new bytes.

If the app's harness cannot do that, each in-flight conversation takes one cold prompt-cache miss. On models where the preserved-thinking check is enforced, the cost is higher. That check ties each thinking block to the conversation that produced it, so those conversations are rejected until their thinking blocks are dropped.